# Walkthrough: from a chat message to its downloads

A Claude Enterprise organization calls the Compliance API's Get chat messages endpoint with a Compliance Access Key that has `read:compliance_user_data`. An assistant message includes these entries, shortened here:

```json
{
  "generated_files": [
    {"id": "claude_file_01Qm7RzKdTgWnYbVx3HcLpE5", "filename": "requirements_tracker.xlsx"}
  ],
  "artifacts": [
    {
      "id": "claude_artifact_01HqRsTuVwXyZa2BcDeFgH4J",
      "version_id": "claude_artifact_version_01KmNpQrSt3UvWxYz5AbCdEfG"
    }
  ]
}
```

Reading messages comes first because downloads work by ID and these files and artifacts have no separate listing. The `files`, `generated_files` and `artifacts` arrays supply the IDs, the project attachments endpoint supplies them for project uploads, and only the artifacts returned by List code artifacts, such as Claude Docs documents, are listed independently.

The spreadsheet's ID starts with `claude_file_`, but it sits in `generated_files`. It therefore goes to Download a Claude-generated file, or to Get generated-file metadata, and both accept any ID from that array:

```bash
curl --fail-with-body -sS \
  "https://api.anthropic.com/v1/compliance/apps/chats/generated-files/claude_file_01Qm7RzKdTgWnYbVx3HcLpE5/content" \
  -H "x-api-key: $ANTHROPIC_COMPLIANCE_ACCESS_KEY" \
  -H "anthropic-version: 2026-10-21" \
  --output "requirements_tracker.xlsx"
```

An ID from `files` uses the segment `files` in place of `generated-files`. Such IDs, and `project_file` attachment IDs, belong to Download file content and Get file metadata.

For the artifact, send the `version_id` to Download artifact content for the text, or to Get artifact metadata. If the export also covers projects, a `project_doc` attachment's ID goes to Get project document content, which returns plain text, or to Get project document metadata.